A scheduled task in Claude Cowork can keep a design spec current ahead of reviews. Ask Claude to set one up, or open Scheduled in the sidebar, and set your customized skill to run each morning, re-reading the channel and folder. An example request:

```
Set up a scheduled task for weekdays at 8am: re-read #checkout-redesign and Design/Checkout-Redesign and re-run /design-handoff, updating the spec file and listing any decisions that changed overnight.
```